# Cancelling a voice dictation in Claude Code

A dictation in the Claude Code CLI normally ends by being finalized, which means the transcribed speech becomes text in the prompt input. Cancelling is the alternative for a recording you don't want. Two keys do it, `Esc` and `Ctrl+C`, and the condition is that no panel, question, or permission prompt is open when you press one.

A cancel has three effects. The microphone stops, the transcript is thrown away, and the prompt returns to whatever it contained before the recording began.

The chance to cancel extends a little past the end of the recording. While you are at the prompt and the transcript of a finished recording is still being processed, either key still cancels. One limit applies to the restoration: if you edited or submitted the prompt during recording or processing, it stays the way you left it.

Both keys have other jobs in Claude Code, and the press that cancels performs none of them. `Esc` leaves Claude's response running instead of interrupting it. `Ctrl+C` does not clear the prompt, and it is not counted as the first of the two presses that exit Claude Code.

As an illustration, suppose Claude is in the middle of a response and you begin dictating a follow-up, then realize the response already covers it. Pressing `Esc` discards the follow-up, puts the prompt back to its earlier state, and lets Claude finish.